The `experimental-ext-server-card` repository holds, in its `docs` directory, the discovery document that specifies the canonical discovery path for MCP Server Cards and their relationship to the AI Catalog, according to SEP-2127, a Model Context Protocol (MCP) proposal created on 2026-01-21. Server Cards describe MCP servers before connection, while the AI Catalog handles domain-level discovery. Cards can evolve independently of the catalog as long as catalog entries can identify Server Cards hosted and maintained elsewhere.